Picking a Claude model does not guarantee that Priority Tier can apply to it, since only some models qualify. On the Claude API's Messages API the count is seven: Claude Haiku 4.5, Claude Sonnet 4.6, Claude Fable 5, and the Opus versions 4.5, 4.6, 4.7, and 4.8. An organization also needs an existing commitment, which Anthropic no longer sells. This short list is the model availability for service tiers, a feature marked as legacy.